**I put permission rules in `.claude/settings.json`, but my Agent SDK app seems to ignore them. Does the SDK even read that file?**

It does. The Claude Agent SDK supports allow, deny, and ask rules in `.claude/settings.json`, and Claude Code loads them without any extra configuration. The first thing to check is whether your app sets the option that chooses which settings get loaded: `setting_sources` in Python, or `settingSources` in TypeScript. Once you set that option, the value has to include `"project"`, or the rules in `.claude/settings.json` don't apply. If you never set the option, the default behavior holds and the rules are read. Workspace trust also bears on when allow rules in a project's file take effect.